To search Jira Cloud issues by release, a query can call `latestReleasedVersion("PROJ")`, `earliestUnreleasedVersion("PROJ")` or `unreleasedVersions()`, where `PROJ` stands for a project key. For issue relationships and activity there are `linkedIssues("PROJ-1")`, `parentEpic("PROJ-1")`, `issueHistory()`, `watchedIssues()` and `votedIssues()`, with `PROJ-1` standing for an issue key. Sprint state is handled by `openSprints()`, `closedSprints()` and `futureSprints()`. The jira-api skill in Anthropic's `claude-tag-plugins` repository lists these eleven among the functions of JQL, the Jira query syntax.

```
project = PROJ AND sprint IN openSprints()
```